**What would I actually learn from "Deploying multi-agent systems using MCP and A2A with Claude on Vertex AI"?**

The on-demand webinar, presented by Anthropic and Google Cloud, lists four things it teaches about Model Context Protocol (MCP) and the Agent-to-Agent protocol (A2A), the standards it uses for multi-agent systems. One is how MCP and A2A complement each other. Another is a deployment skill: putting an MCP server on Google Cloud. A third covers how to start building servers and clients for these standards from scratch. The last is aimed at production development and shows how to use advanced implementation patterns.